# Pull request: add mark removal to ZDR offboarding (Claude API, Python SDK)

**What this adds.** A final step for taking an end customer (a company we serve) off zero data retention (ZDR). It clears the eligibility mark, the `efs_edc_20261119` key in `policy_attestations` on the customer's user profile.

**The call.**

```python
client = anthropic.Anthropic()

profile = client.beta.user_profiles.update(
    "uprof_011CZkZCu8hGbp5mYRQgUmz9",
    policy_attestations={"efs_edc_20261119": None},
    betas=["platform-efs-attestation-2026-11-05"],
)

print(profile.policy_attestations)
```

Removal reuses what we already have for marking. It's the same user profile update (`POST /v1/user_profiles/{id}`) with the same `platform-efs-attestation-2026-11-05` beta. Only the value differs: marking sends an object such as `{"type": "list", "eligibility_list_id": "elst_..."}`, and removal sends `null`, written `None` in Python.

**Preconditions the caller must meet.**

- The customer's requests are no longer being sent with ZDR. That routing change is what ends ZDR. Clearing the mark doesn't do it for us, so this call always comes second.
- The customer doesn't also have Enterprise Frontier Safeguards through us. If they do, offboarding stops after the routing change and the mark stays on the profile.

**How to verify.** The printed `policy_attestations` should have no `efs_edc_20261119` key. The key disappears from the response.

**Notes for reviewers.** The SDK's beta method needs the beta passed explicitly, as shown. A missing beta header returns `400`. As with marking, we send no beta whose name starts with `user-profiles-`.